Enterprise Frontier Safeguards (EFS) on Claude Platform is not a HIPAA-eligible service, and a company's Business Associate Agreement (BAA) with Anthropic does not cover it. Protected health information (PHI) must not be sent to a workspace that uses EFS. The prohibition includes PHI that a company sends on behalf of its own customers.